Two years was the timeframe Spotify's Niklas Gustavsson privately thought plausible for people to give up the integrated development environment (IDE); two months was how long it took him. He called the resulting shift in how he worked unlike any in his 30 years in the field. The forecast he had silently dismissed as crazy, that no one would use an IDE at year's end, came from Boris Cherny, in about the September before the two spoke on Office Hours.